A chief operating officer at a logistics firm has budget approved for an AI tool and wants a calendar for getting it into daily use. Anthropic's guide "Deploying Claude across your organization" offers one for Claude Cowork, in three phases over six months. Evaluate, in Month 1, gets champions, the early power users, to Level 1, where they are familiarizing themselves with the tool. Pilot, in Months 2-3, takes those champions to Levels 2 and 3, building and then scheduling their own skills, which are reusable encoded workflows. Scale, in Months 4-6, provisions what they built as Level 4 department plugins for everyone else. The phases are kept separate because, in the guide's words, each has "a different audience, motion, and success signal."